Facing a blank page and a deadline, a contract medical writer wants sample wording for the list of people who can't enroll in a trial. Section 5.2 Exclusion Criteria of the NIH-FDA Phase 2/3 clinical trial protocol template, in the clinical-trial-protocol skill of Anthropic's anthropics/healthcare repository, supplies eight example items to customize as needed. They are current use of disallowed concomitant medications; presence of specific devices, such as a cardiac pacemaker; pregnancy or lactation; known allergic reactions to components of the study intervention; febrile illness; treatment with another investigational drug or other intervention; current smoking or tobacco use; and any physical or psychological condition, diagnosis or exam finding that precludes participation. The febrile illness, investigational treatment and tobacco items each carry a time frame that the writer specifies. The template also says to add a statement about equitable selection.